Requests to Zoom's token endpoint, `https://zoom.us/oauth/token`, must name a grant type that the endpoint accepts. Examples of valid values, as given in the Zoom plugin's `oauth-errors.md` file, are `authorization_code`, `refresh_token`, `account_credentials`, `client_credentials` and `urn:ietf:params:oauth:grant-type:device_code`. Sending an unsupported value returns "Grant type is not supported from token endpoint.", and switching to a valid one is the fix. Zoom reports this failure as OAuth error 4705.